A 3D printing helper on `claude-opus-5-6` is prompted to put the precise printer commands in its running commentary so that hobbyists can paste them while the agent keeps working. What appears is a one-line description of the commands.

The commentary consists of progress updates, the beta feature that returns Claude's notes between tool calls as `thinking` blocks. Even with thinking `display: "updates"` and the `thinking-display-updates-2026-08-18` beta, the returned text is a summary of the note, normally a sentence or two. It suits status lines and is the wrong place for verbatim content.

When Claude has to show exact text such as code during a turn, give it a tool that sends the user a message. The helper displays that tool's message for the printer commands and keeps progress updates for general status.